Samira, an administrator at a construction company, has decided which people should be able to ask Claude for help in Slack. She expects to configure that twice, once for channels and once for private chats, and can find only one control.

One is all there is. For Claude Tag, which is Claude working in Slack on Team and Enterprise plans, the `Who can tag Claude` setting decides who can use it, and it applies to channels and direct messages alike.

To change it, she opens claude.ai's Organization settings › Products › Claude Tag, clicks `Edit` on the `Who can tag Claude` row, chooses an option, and clicks `Save`. The default is `Anyone in your connected Slack workspaces`. The narrower option is `Only members of your organization` on a Team plan and `Only roles with Claude Tag access` on Enterprise.